Gareth plans conferences and has one long thread about a venue schedule in the Claude tab of Claude Desktop on third-party (3P). He sends a large request and gets the card `Your context window is full`. The session tried to compact the conversation, meaning to shorten it by summarizing, and the summary request failed. IT says that the LLM gateway will be fixed by evening, but Gareth wants to keep working now.

The card offers two actions for different moments. While summary requests still fail, **Go back** removes his last message and puts its text back in the message box, so he can trim it and go on with a smaller request. After the cause is fixed, **Try again** compacts the conversation and finishes the stopped turn. Gareth chooses **Go back** and asks only about the first day's sessions.